**Q: There's a long hash-looking `ip_ranges_version` in the IP allowlist response. Can I just ignore it?**

You can if you only read the list, but keep it if you plan to replace the ranges afterwards. In the response from the Claude API's beta endpoint `GET /v1/organizations/ip_allowlist`, `ip_ranges_version` is an opaque version string for the `ip_ranges` array:

```json
"ip_ranges_version": "308c1d686d21b8f5ba8ad995ce27a5c68ffb2278b0979e6446406b4fdb02a5ae"
```

Sending it along with a replace guarantees that the replace cannot overwrite a change made since your read. Suppose a teammate adds a range after you fetch the list: including the version stops your replace from wiping out that addition. Since the value is opaque, pass it back unchanged and don't try to interpret it.